`client.beta().models()`, `client.beta().messages()` and `client.beta().messages().batches()` in the Anthropic Rust SDK mirror the non-beta resources `client.models()`, `client.messages()` and `client.messages().batches()`. Each beta method calls the same endpoint path as its counterpart and takes a params type with the same name. The difference lies in the return types, which carry a `Beta` prefix: `BetaMessage` instead of `Message`, `BetaModelInfo` instead of `ModelInfo`, and `BetaMessageBatch` instead of `MessageBatch`.

```rust
// params is a MessageCreateParams; both call POST /v1/messages
client.messages().create(params).await        // Message
client.beta().messages().create(params).await // BetaMessage
```